A wedding-planning app builds three separate Claude clients: a normal one, an impatient one for toast suggestions, and a persistent one for the final seating chart. Keeping three constructors in step has become a chore.

One client is enough in the Anthropic Python SDK. Values of `timeout` and `max_retries` given to `Anthropic(...)` become the default for all requests, and `client.with_options(...)` swaps in other values for an individual request.

```python
client = Anthropic(timeout=20.0)  # default for all requests

client.with_options(timeout=5.0).messages.create(
    max_tokens=1024,
    messages=[{"role": "user", "content": "Suggest a short toast."}],
    model="claude-opus-5-6",
)

client.with_options(max_retries=5).messages.create(
    max_tokens=1024,
    messages=[{"role": "user", "content": "Draft the seating chart."}],
    model="claude-opus-5-6",
)
```

The toast request gets a 5-second timeout, and the seating request may be retried five times in place of the default two. Other calls keep the client's settings.